On a phone, you can ask Claude for a design in any conversation, view the result full screen in the Artifacts tab, and edit it. What you can't do there is change who has access to the design or what those people are allowed to do. For that, switch to Claude on web or desktop. This is the mobile limitation of Claude Design: the Claude app for iOS and Android has no way to change sharing settings.